While moving rules out of prompts and into tool code, a backend developer realizes that two of her edits change behavior other teams are responsible for. She wants an example of how to raise that.

The support-desk example plan in Anthropic's single-agent-loop-kit repository (audit dated 2026-10-08) put such items under its open questions for owners. For the `account` subagent, whose prompt said "never print a full street address", it asked whether it was OK to mask the address in the `get_account` tool output rather than rely on the prompt.

For the `returns` subagent, eligibility was enforced only by the prompt, and the plan called for moving the check into the `create_return` tool. Its open question was who signs off on that move. The developer can list her two edits the same way, one question per owning area.